Making a Claude-powered app cheaper or faster without giving up quality is a job for the same loop that raises quality scores. The number being moved is cost or latency, the direction is down, and the requirement is that quality holds as the codebase changes from round to round against a fixed eval. Developers pursue this kind of target just as often as a better score. The workflow that covers both is hill-climbing on an eval, invoked as `/claude-api hillclimb`.